**Which headers to allow for an archive call**

Tomasz maintains the internal HTTP wrapper that every team at his logistics company uses to reach outside services. The wrapper drops any header that it doesn't recognize, and a colleague wants to archive Managed Agents threads through it. Tomasz needs to know which endpoint headers to let through.

Archive Session Thread, a beta endpoint of the Claude API at `POST /v1/sessions/{session_id}/threads/{thread_id}/archive`, accepts three optional headers. `anthropic-version` is a string. `anthropic-beta` is an array of beta names. `anthropic-workspace-id` is a string. A request can also carry its credentials in `Authorization` and a `Content-Length` of 0, as this one does while setting two of the three optional headers:

```bash
curl https://api.anthropic.com/v1/sessions/$SESSION_ID/threads/$THREAD_ID/archive \
    -X POST \
    -H 'Content-Length: 0' \
    -H 'anthropic-version: 2026-10-21' \
    -H 'anthropic-beta: managed-agents-2026-04-01' \
    -H "Authorization: Bearer $ANTHROPIC_API_KEY"
```